A greenhouse-monitoring service calls the Claude API over plain HTTP, without an SDK. Its sync job stops fetching a list whenever a response "looks short", and the developer does not trust that guess.

On Claude API list endpoints that use `page` cursors, the response says when to stop. The loop is:

1. Send the request, optionally with `limit`, the maximum number of items per page.
2. Read the items from the response's `data` array.
3. If `next_page` is `null`, there are no more results.
4. Otherwise send the `next_page` value as the `page` query parameter.

For the beta Sessions API, a follow-up request line looks like this:

```
GET /v1/sessions?limit=20&page=<next_page value>
```

Some endpoints, including the Models API and the Message Batches API, use `after_id` and `before_id` instead, so this loop does not apply to them.